An engineer's build assistant only sometimes launches slow test jobs. To keep requests tidy, she plans to add the idle-until-ready tool to her tool list only at the moment a job turns out to be slow.

With the Claude Messages API, the better plan is to include the wait tool from the start. The wait tool, which the model calls when it has nothing to do until a running tool call has a result, should be declared from the first request of a conversation so that `tools` does not change midway:

```json
"tools": [
  {"type": "wait_20261101", "name": "wait"}
]
```

At a certain point the declaration becomes mandatory. A request must declare `wait_20261101` once `messages` holds a `tool_result` whose `status` is `running`, or a later result for that same call. She therefore keeps the entry after a test job finishes, since its later result is still in `messages`.